A florist has a spring promotion plan written up and signed off, but turning it into dated posts, images, captions and emails would eat her week. The canva-creator skill, part of Anthropic's small-business plugin in the anthropics/knowledge-work-plugins GitHub repository, is written for this handoff. It takes an approved content brief and executes the campaign end-to-end. Following the skill, Claude builds the posting calendar, generates Canva designs for the social posts, drafts caption and email copy, and stages the social sends in HubSpot. Every step requires the owner's explicit approval, so the florist reviews each piece before the work moves on. In Claude Code, she can install the plugin with these commands:

```bash
claude plugin marketplace add anthropics/knowledge-work-plugins
claude plugin install small-business@knowledge-work-plugins
```